**Q: Credentials for Zoom Meeting SDK on Linux. What's the full list?**

According to the Meeting SDK Linux preflight runbook in the Zoom plugin for Claude (part of Anthropic's knowledge-work-plugins repository), there are three groups to confirm. First come the Meeting SDK app credentials, which are the Client ID and Secret. Second is the Meeting SDK signature/JWT, which is generated on your backend. Third are the meeting identifiers, `meetingNumber` and the password. A ZAK belongs with that third group: it is the credential used for host start flows, and the runbook lists it as required when needed for those flows. Confirming these credentials is the runbook's second check, after the integration surface.